**Q: Can I set defaults for every tool on an MCP server in one place and still treat a few of them differently?**

Use `BetaMCPToolset`, a member of the `BetaToolUnion` type in the Claude beta Messages API. It is the configuration for a group of tools from an MCP server. With it you configure two things for all tools from that server: their enabled status and `defer_loading`. Optional per-tool overrides let individual tools depart from the group setting. On the custom `BetaTool` type, `defer_loading` set to true means that the tool is not included in the initial system prompt and is only loaded when tool search returns it via a `tool_reference`.